**From images and PDFs in to typed, cited answers out**

Say an app accepts screenshots and PDFs in several languages and must return streamed, cited or typed results. Images are covered by vision, documents by PDF support and the Files API, and languages by multilingual support. Citations, search results and message streaming are available, along with structured outputs and their typed helpers. The app can also use Agent Skills, either pre-built or custom. A team billing through Google Cloud finds every one of these in Claude Models on Google Cloud (Anthropic managed), which Anthropic runs.